On her first week at an agency, Priya is handed a bug in a large PHP application. The faulty behavior passes through several classes spread over many files, and she does not yet know how the project fits together. She wants Claude Code's help following the path from one method to the next.

The PHP LSP plugin is aimed at that kind of work. According to its marketplace listing, it helps Claude better understand a PHP codebase's structure and navigate between files, classes and methods with precision. The plugin does this by integrating Intelephense, a PHP language server, whose features in the plugin include go to definition, find all references and symbol search.

Priya's setup has two parts: installing PHP LSP in Claude Code and running `npm install -g intelephense`, since the plugin requires Intelephense globally.